A data analyst exports Jira Cloud tickets through the REST API and looks for the column that the sales team sees on screen as a customer tier. She finds no such name, only entries that begin with a fixed prefix and end in digits.

These are custom fields. The jira-api skill in claude-tag-plugins notes that all custom fields appear in the Jira Cloud REST API as `customfield_NNNNN`, where `NNNNN` is a number. The mapping between those identifiers and the names people see comes from `/rest/api/3/field`:

```
curl -u email:api_token -H "Accept: application/json" "${JIRA_BASE}/rest/api/3/field"
```

Here `${JIRA_BASE}` is the site address, such as `https://your-domain.atlassian.net`. The field's `id` is stable but its display name isn't, so her export script should refer to the `customfield_NNNNN` identifier and use the name only for labels.